Before uploading an experimental build of a finance plugin, Grace wants to know whether it will go straight out to everyone. Her habit has been to upload late on Fridays and hope.

The Plugins API for Claude Enterprise organizations exposes the answer as `served_version_pinned`, a boolean on the Plugin object. The served version is the one claude.ai gives to members. The field is true once that version has been pinned, which is done through Update Plugin or in claude.ai. While it is false, a new version normally becomes the served version when it is stored.

If Grace sees `false`, she should expect her build to reach members on upload, and she can pin the current version first. "Normally" leaves exceptions: a version saved in claude.ai can wait for its content scan before being served.